An oncology fellow is drafting her first protocol, and her main outcome is how long patients go before their disease progresses. What matters is when the event happens, and she isn't sure which model to name.

The clinical-trial-protocol skill in Anthropic's anthropics/healthcare repository calls this a time-to-event endpoint. For a primary efficacy endpoint of this kind, its Step 4 instructions specify Cox regression:

```
h(t) = h0(t) × exp(Treatment + [Covariates])
```

Subsection 9.4.2 of the protocol then reports the hazard ratio with a 95% confidence interval, a p-value, Kaplan-Meier curves, a log-rank test and the median time-to-event. The skill also requires a check of the proportional hazards assumption using Schoenfeld residuals. Its general approach says that when assumptions are violated, the analysis turns to transformations or nonparametric tests.